At a company making warehouse inventory software, a developer asks the identity team for a JWT that his service can present to `auth.claude.com`. To cut down on fetches, he requests one valid for a whole day.

In Claude Platform OAuth (beta), this JWT is the client assertion, and its lifetime is capped: `exp` can fall no later than the issuer's maximum lifetime after `iat`, and that maximum defaults to 1 hour. A day-long token breaks the default limit.

Five claims are mandatory:

- `iss`: the identity provider's issuer URL, exactly as registered through Workload Identity Federation.
- `sub`: the back end's subject, which has to match the app's subject pattern when one is set.
- `aud`: the single audience from the app's settings.
- `iat`: when the provider issued the JWT.
- `exp`: when it expires.